Whether an application runs adaptive thinking or extended thinking, it can stream status lines about Claude's current work, provided the model is Claude 4 or later. Supported model IDs include `claude-opus-5-6`, `claude-sonnet-4-6` and `claude-haiku-4-5-20251001`. The Messages API feature that covers both thinking modes on these models is thinking titles, which is in beta and is requested on a streamed call with `thinking.display` set to `"titles"`.